Marta builds a meal-planning app and has an agent return recipes as JSON. She maintains the expected shape twice, once as a long hand-typed JSON description and once as types in her code, and the two keep drifting apart.

The Claude Agent SDK's structured outputs feature, which returns validated JSON matching a schema when an agent finishes, lets her define the shape once. In TypeScript she can write it with Zod, and in Python with Pydantic. Either library generates the JSON Schema for her and parses the response into a fully typed object with autocomplete and type checking.

```typescript
import { z } from "zod";

const Recipe = z.object({
  name: z.string(),
  steps: z.array(z.string())
});
const schema = z.toJSONSchema(Recipe, { target: "draft-7" });
```

The `draft-7` target is needed because the SDK validates schemas with JSON Schema draft-07. A Python teammate would call `Recipe.model_json_schema()` on a Pydantic model instead.